The CoinMarketCap plugin in the Claude marketplace includes six tools named for technical analysis, news, narratives and events. The technical analysis pair is `get_crypto_technical_analysis` and `get_crypto_marketcap_technical_analysis`. News and narratives appear as `get_crypto_latest_news` and `trending_crypto_narratives`. Two more names refer to upcoming events: `get_upcoming_macro_events` and `us_equity_upcoming_event_calendar`. These six sit within a list of 22 tools on the plugin's page.